**Q: If I publish a Server Card for my MCP server, what stops crawlers and clients from hammering that URL?**

SEP-2127 (created 2026-01-21) splits the denial-of-service defense between both sides. Servers SHOULD rate-limit their discovery endpoints, and clients SHOULD respect cache headers.

A Server Card is a publicly accessible, read-only document served over HTTP that describes a remote Model Context Protocol server. As the operator, put a rate limit on the endpoint that serves yours. If you also write a client or a registry crawler, have it honor the cache headers on the cards it fetches. The full threat model and the normative caching requirements live in the `modelcontextprotocol/experimental-ext-server-card` repository.